Organization-level rate limits govern the Claude Enterprise Analytics API, which serves engagement, adoption, and cost data to Claude Enterprise organizations. The default is 60 requests per minute, shared across all endpoints in this API. The limit does not apply separately to each key, so an organization holding several Analytics API keys has no more capacity than one holding a single key. If the default is too small for a use case, the organization contacts its Anthropic account team to discuss adjusting it.